**Getting a tool's JSON schema from a signature and docstring**

A tool definition can be derived from Python code rather than typed by hand. For the function below, the Anthropic Python SDK produces `"name": "sum"`, uses "Adds two integers together." as the `description`, and builds an `input_schema` of `"type": "object"`. That schema has integer properties `left` and `right`, each described with its `Args:` text, lists both under `required`, and sets `"additionalProperties": false`. The decorator that reads the arguments and docstring is `@beta_tool`.

```python
from anthropic import beta_tool

@beta_tool
def sum(left: int, right: int) -> str:
    """Adds two integers together.
    Args:
        left (int): The first integer to add.
        right (int): The second integer to add.
    """
    return str(left + right)
```